Suppose a subagent called `code-reviewer` in a Claude Managed Agents multiagent session (beta) stops because it needs a tool permission or a custom tool result from your client. The session-level event stream, known as the primary thread, then carries an event like this one:

```json
{
  "type": "session.thread_status_idle",
  "id": "sevt_01ABC...",
  "session_thread_id": "sthr_01DEF...",
  "agent_name": "code-reviewer",
  "stop_reason": {
    "type": "requires_action",
    "event_ids": ["sevt_01XYZ..."]
  }
}
```

The IDs of whatever is pending sit in `stop_reason.event_ids`. Recognize the situation by the event type `session.thread_status_idle` paired with the stop reason `requires_action`.